Maven Bio's Claude marketplace listing describes a sequence that begins with a question asked in plain language. According to the listing, which names no particular model version, Claude then resolves the entity, pulls canonical records and reads the primary source. Two of its examples show the result: a landscape query returns the programs in a given indication, and a claim about an approval traces back to the FDA letter itself.